**`form-action` and plugin server sign-in timeouts**

The `form-action` directive of a `Content-Security-Policy` header can cause a sign-in to a plugin's remote MCP server to time out in Claude Desktop on 3P (third-party). The header comes from the authorization server or from a proxy in front of it. If the directive doesn't allow `claude:`, the browser can block the `claude://` link from the consent page, and it can do so without showing an error.